**Contents of a ToolUse block**

A ToolUse block is the part of a Claude API assistant message that tells the developer's code which tool (a function made available to Claude) to call. It includes four things. The first is an ID for tracking the tool call. The second is the name of the function to call, such as "get_current_datetime". The third is the set of input parameters, formatted as a dictionary. The fourth is the type designation, which is "tool_use".